"Which option on the tool runner lets a slow tool finish in the background?" asks a backend developer whose accounting product has Claude trigger month-end reconciliations. The tool runner in Anthropic's SDK isn't the place to look: it doesn't support async tools, the Claude API feature for running a slow tool in the background and delivering its result later. A program that uses async tools needs a loop of its own that calls the Messages API directly. In Python, that begins with a plain client:

```python
import anthropic

client = anthropic.Anthropic(max_retries=10)
```

The developer's code then starts the reconciliation, answers Claude's calls to the `wait` tool, sends the final result once it is ready, and ends any call that it stops. The model must be one that supports async tools.